**Q: Turning on fast mode moved me to Opus 5.5. When I turn it off, Claude Code puts me back on my old model, yes?**

No, it leaves you where you are. Fast mode is the faster, higher-priced configuration toggled with `/fast`, and on the Anthropic API enabling it switches you from most models without fast mode to Opus 5.5 by default. Running `/fast` again to disable it changes only the speed, so in your case you remain on Opus 5.5 at standard speed. To go back to your earlier model or pick another one, use `/model`.